The `action` field of `claude_artifact_connector_share_created`, the Claude Compliance API activity for a member turning on Live sharing of a connector (MCP server) on an artifact, tells a new share from a replacement. `created` means the share was new. `replaced` means it took the place of the member's earlier share of that connector on that artifact, with a new set of approved calls. The listed value `unspecified` is never emitted. More values may be added over time, and an unrecognized one should be treated as `created`.